**How a worker checks a self-hosted environment's queue**

A worker serving a self-hosted sandbox environment on the Claude API has to find out whether work items are waiting in that environment's queue. It does so by long polling with an HTTP GET request, placing the environment's string ID in the URL as `environment_id`:

```
GET /v1/environments/{environment_id}/work/poll
```

This beta endpoint is named Poll for Work. Anthropic's SDKs and CLI ship a pre-built environment worker that sends the request on its own, so developers do not have to write the call themselves.